# Choosing a plugin name for the Claude plugin directory

Settle the `name` in `.claude-plugin/plugin.json` before you submit. The developer portal's validation gives a name problem one of three results: a block, which prevents submission until fixed; a hold, which lets you submit but has an Anthropic reviewer read the version before it goes live; or a warning, which needs no fix to submit. Test a candidate against these questions.

**Does it fit the pattern?** Use lowercase letters, digits, and hyphens, at most 64 characters, with a letter or digit at each end. Non-ASCII characters block with **Non-ASCII identifier**. Other departures, such as uppercase letters, only warn.

**Is it distinctive?** The whole name can't be a reserved word such as `claude`, `anthropic`, `official`, `plugin`, `mcp`, or `test`. It also can't be a marketplace name reserved for Anthropic or present the plugin as official. These cases block with **Name is taken**. A purely generic name such as `test-plugin` is held with **Name may be confused with an existing listing**. Build on your own product or project name.

**Does another organization's plugin use it?** The same name blocks with **Name is taken**, and changing only capitalization or punctuation still counts as the same name. A look-alike is held.

**Could it pass for someone else's?** If the name, `displayName`, or `author.name` could be mistaken for an existing plugin, publisher, connector, or well-known brand that isn't yours, expect a hold. Its title is **Name matches a known brand**, **Name may be confused with an existing listing**, or, for `author.name`, **Publisher name may be confused with another**.

**Is the plugin a fork?** Forks are allowed. Rename yours, or it is held with **Fork uses the upstream project’s name**.